When an invention disclosure clears enough checks, or its problems are clearly fixable, the next move is a prior-art search and attorney review; when a check raises something that needs more information, a specialist's review or a clarifying question to the inventor, that specific open item has to be named before a pursue-or-decline decision is made. Anthropic's invention-intake skill, in the claude-for-legal ip-legal plugin, labels the first outcome PURSUE and the second INVESTIGATE. The former is never a finding of "patentable," only "passes the initial screen, investigation warranted."